Working with the Claude Files API from Rust goes beyond sending files up and bringing them down. A program may also want to see which files exist, look up metadata for one, or remove one. In addition to `upload` and `download`, the Anthropic Rust SDK handles those three jobs on `client.files()` through `list`, `retrieve_metadata` and `delete`, respectively.